**Converting Python exceptions into browser tool results**

Browser automation can raise, and an uncaught exception would leave Claude's calls unanswered. Inside a loop over `response.content`, skip blocks where `block.type != "tool_use" or block.toolset_name != "browser"` (other declared tools get routed there), start each result as `{"type": "tool_result", "tool_use_id": block.id, "toolset_name": "browser"}`, and wrap your own handler:

```python
try:
    result["content"] = handle_browser_action(block.name, block.input)
except Exception as err:
    result["content"] = f"Error: {err}"
    result["is_error"] = True
    failed = True
```

Once `failed` is set, remaining blocks get `Not executed: an earlier action in this turn failed.` with `is_error` set to `True`. This is the tool-call step for the Claude API's browser use tool (`browser_toolset_20260801`).